Wanting agents to stop launching their own multi-agent scripts, the engineer behind a restaurant menu builder added a line to `.env` on the server. Agents kept starting new background jobs.

The feature she wants to disable is dynamic workflows (beta) in self-hosted Claude Managed Agents, and the switch belongs in the YAML settings file, not in `.env`:

```yaml
workflows:
  enabled: false
```

After adding it, she applies the change. Workflow runs, the background executions of those scripts, that are already open continue until they finish or she ends each one.

There is preparation to do first: while the feature is off, a session can't be started with an agent that still has workflows, so owners of such agents should turn them off beforehand.